Streaming pipelines in Atlas Stream Processing involve workspaces, connections and processors, and a Claude user can create, monitor and manage all three from a conversation. The plugin responsible is MongoDB Atlas, available in the Claude marketplace. Its stream tools are `atlas-streams-build`, `atlas-streams-discover`, `atlas-streams-manage` and `atlas-streams-teardown`, four entries in the tool list that share the `atlas-streams-` prefix.